**When AWS Cost Explorer shows too little detail for Claude Platform on AWS**

An aggregated Claude Consumption Unit (CCU) line item is what AWS Cost Explorer displays for Claude Platform on AWS. For costs separated by workspace or model, go to the Claude Console and open the **Cost** page. For token counts by dimension, workspace, or model, open the **Usage** page instead. A request you just sent may be missing from **Usage** at first, because the data can lag by a few minutes.